Editors at a publishing house consult an open, login-free style-guide service from Claude in Word, but the add-in keeps showing "Connect" beside it. The IT lead added the service in the Enterprise Admin Console.

The house runs the Claude for M365 add-ins through an LLM gateway, and the style guide is a connector, an MCP server. "Connect" on a server that needs no authentication means the add-in is offering a sign-in that the server can't complete. For a server from the Enterprise Admin Console, the IT lead makes two changes:

1. Add at least one entry under "Headers", such as `X-Tenant-ID`.
2. Set "OAuth" to "None".

The server must allow that header under CORS, the browser's check on cross-origin requests, so she reviews the add-in's CORS requirements for connectors. An add-in that is already running can keep showing "Connect" until it reloads.